Creating an MCP App with the MCP Apps SDK, the software development kit for such apps, is the task that one Claude marketplace plugin is built around. That plugin packages skills aimed at this work, and it appears in the marketplace under the name MCP Apps, the same name as the apps and the SDK it concerns.